**Workspace scope versus organization scope**

Personal keys (which act as you) and service account keys (which act as a service account) arrived in the Claude Console on August 27, 2026 with two possible scopes. One is a single workspace. The other is the organization. An organization-scoped key works on admin endpoints, and it also works in any workspace where its account is a member and can use the API. Both conditions apply to each workspace.